**Porting exercise: a queue drain from Python to Go**

A team has a Python service that empties the work queue of a Claude Managed Agents self-hosted environment whenever a `session.status_run_started` webhook arrives, and wants the same behavior in Go. The Python original claims items with the poller and services each one with `handle_item`:

```python
async def drain() -> None:
    async for work in client.beta.environments.work.poller(
        environment_id=environment_id,
        environment_key=environment_key,
        block_ms=None,
        reclaim_older_than_ms=2000,
        drain=True,
        auto_stop=False,
    ):
        await client.beta.environments.work.worker(workdir="/workspace").handle_item(
            work_id=work.id,
            environment_id=environment_id,
            session_id=work.data.id,
            environment_key=environment_key,
            work_secret=work.secret,
        )
```

The port keeps the same two halves. The Go SDK has no `RunOne` convenience that claims and runs an item in one call, so `environments.NewWorkPoller` claims and `worker.HandleItem` services each `poller.Next()` item. In this code, `worker` is the service's environment worker.

```go
go func() {
	ctx := context.Background()
	poller := environments.NewWorkPoller(ctx, client, environments.WorkPollerOptions{
		EnvironmentID:      environmentID,
		EnvironmentKey:     environmentKey,
		BlockMs:            param.Null[int64](),
		ReclaimOlderThanMs: param.NewOpt[int64](2000),
		Drain:              true,
		AutoStop:           param.NewOpt(false),
	})
	for poller.Next() {
		item := poller.Current()
		worker.HandleItem(ctx, environments.HandleItemOptions{
			WorkID:         item.ID,
			EnvironmentID:  item.EnvironmentID,
			SessionID:      item.Data.ID,
			EnvironmentKey: environmentKey,
			WorkSecret:     item.Secret,
		})
	}
}()
```

Three translations stand out. Python's `block_ms=None` becomes `param.Null[int64]()`. The values `2000` and `False` are wrapped in `param.NewOpt`. The session ID moves from `work.data.id` to `item.Data.ID`.

The way the drain is launched changes too. The Python handler starts it with `asyncio.create_task(drain())` and holds a reference to the task if the framework might garbage-collect it. The Go handler starts a goroutine off `context.Background()`, and a TypeScript port would use a detached promise. In every language the drain runs in the background, outside the HTTP handler's wait.